One driver wants to know when the office is open, another asks whether home charging equipment is covered, and a third wants a quote. A single Claude support chatbot faces all of them, so its prompt cannot be built around one kind of request. Each reply also has to be appropriate for the company, which takes guidance and background information. A strong customer support prompt for Claude therefore balances two needs: sufficient direction and context on one side, and flexibility across varied inquiries on the other.